# How to run a message batch with the Anthropic Rust SDK

In the Anthropic Rust SDK (`anthropic-sdk-rust`), message batches are handled through the nested accessor `client.messages().batches()`. Each step below names the method, the endpoint behind it, and the type that awaiting the call returns.

1. **Count tokens first, if the number is needed.** This method is on `client.messages()` itself, one level above batches. Call `count_tokens` with a `MessageCountTokensParams`. It posts to `/v1/messages/count_tokens` and returns `MessageTokensCount`.
2. **Submit the batch.** Pass a `BatchCreateParams` to `create`, which sends `POST /v1/messages/batches` and returns a `MessageBatch`.
3. **Look the batch up again.** `retrieve(BatchRetrieveParams)` sends `GET /v1/messages/batches/{message_batch_id}` and also returns a `MessageBatch`. To see batches in a list, use `list(BatchListParams)`, which sends `GET /v1/messages/batches` and returns `Page<MessageBatch>`.
4. **Read the output.** Results have a dedicated method, `results(BatchResultsParams)`. It requests `GET /v1/messages/batches/{message_batch_id}/results` and returns a `JsonlStream<MessageBatchIndividualResponse>`.
5. **Cancel or delete when required.** These are two separate operations. `cancel(BatchCancelParams)` sends `POST /v1/messages/batches/{message_batch_id}/cancel` and returns a `MessageBatch`. `delete(BatchDeleteParams)` sends `DELETE /v1/messages/batches/{message_batch_id}` and returns `DeletedMessageBatch`.

The calls for steps 2 to 4 look like this, where each argument is an already built params struct of the type named above:

```rust
client.messages().batches().create(create_params).await     // MessageBatch
client.messages().batches().retrieve(retrieve_params).await // MessageBatch
client.messages().batches().results(results_params).await   // JsonlStream<MessageBatchIndividualResponse>
```

Three of the six batch methods (`create`, `retrieve` and `cancel`) share the `MessageBatch` return type, while `list`, `delete` and `results` each return something different.